**Q: We run two services, one on Claude Sonnet 5.5 and one on Claude Sonnet 4.6. Both need new tool definitions for Claude Sonnet 5.6. Same rollout plan for each?**

Use two plans. Sonnet 5.6 checks that the system prompt, tools and earlier messages before a returned thinking block are unchanged.

For the Sonnet 5.5 service, make system prompt or tool changes in new conversations, because the check also covers Sonnet 5.5's thinking blocks. Claude Haiku 5.5 follows the same rule.

For the Sonnet 4.6 service, you can make the changes as you switch, as you can from Claude Sonnet 5, Sonnet 4.5, Sonnet 4 or Haiku 4.5. One exception applies: if a conversation already holds blocks from a model with preserved thinking, also drop the failing blocks.